**Q: Am I right that Anthropic's campaign-plan skill uses cost per click as the yardstick for every paid channel?**

No, the typical metrics differ by channel. In the campaign-plan skill of Anthropic's marketing plugin, CPC (cost per click) appears only for search ads and social ads. Search ads use CPC, CTR (click-through rate), conversion rate and CPA (cost per acquisition). Social ads use CPM (cost per thousand impressions), CPC, CTR, CPA and ROAS (return on ad spend). Display/programmatic is measured by impressions, CPM and view-through conversions. Sponsored content is measured by engagement, leads and cost per lead. For events and sponsorships, the metrics are leads, meetings and pipeline influenced.